A product manager at a travel company wants to try Claude Code, but her seat is the **Chat** type and only the engineers hold **Chat + Claude Code** seats. Her administrator, meanwhile, keeps a spreadsheet of who has which seat and dreads sorting it out when the contract renews.

Renewal resolves both problems. A usage-based Claude Enterprise plan with Chat and Chat + Claude Code seats transitions automatically, at its next contract renewal, to the single Enterprise seat model. All users move to the all-inclusive Enterprise seat, which is priced per user per month and includes Claude Code access. The product manager will get Claude Code with that seat. The seat fee covers access only, and usage is billed separately at standard API rates. Until renewal, the current seat types and pricing stay in place.